The science teacher plan in Anthropic's `k12-lesson-differentiation` skill ends with four parts: Anchor Activity, "Why this works (1)", "Why this works (2)" and Next Steps. The Anchor Activity, pulled with `from_shared: anchor_activity`, is the same student-facing task that is printed on every worksheet, plus one teacher-only line on when to deploy it. It must require the Science and Engineering Practice (SEP) that the lesson foregrounds. Each "Why this works" part gives one specific tier design choice together with the reasoning for it.